Anthropic's synthesize-research skill (product-management plugin, anthropics/knowledge-work-plugins repository) lists five common survey analysis mistakes. The first is reporting averages without distributions. The second is ignoring non-response bias, since people who did not respond may be systematically different. The third is over-interpreting small differences; the skill calls a 0.1 point change in NPS noise, not signal. The fourth is treating Likert scales as interval data, because the gap between "Strongly Agree" and "Agree" is not necessarily the same as between "Agree" and "Neutral". The fifth is confusing correlation with causation in cross-tabulations.